One channel name that can't be found does not end a multi-channel Slack digest. Claude is instructed to report the problem and keep going: "If a channel name can't be found, let the user know and continue with the remaining channels." That sentence is the sixth and last step of `channel-digest`, a command of the partner-built Slack plugin in the GitHub repository anthropics/knowledge-work-plugins, which summarizes recent activity across a comma-separated list of channels.